`messages`, in a Python Messages API request that returns a tool result for interleaved thinking (reasoning between tool calls), has three entries: the user's question, Claude's first response with a `tool_use` block, and a user message with a `tool_result` block. The `tool_use_id` of the result equals the `id` of the call. The assistant entry also keeps any thinking blocks.

```python
tool_use_id = "toolu_01D7FLrfh4GYq7yT1ULFeyMV"

response = client.messages.create(
    model="claude-opus-5-6",
    max_tokens=16000,
    thinking={"type": "adaptive", "display": "summarized"},
    tools=tools,  # defines get_record
    messages=[
        {
            "role": "user",
            "content": "Will product MUG-7 sell out before a reorder lands?",
        },
        {
            "role": "assistant",
            "content": [
                {
                    "type": "tool_use",
                    "id": tool_use_id,
                    "name": "get_record",
                    "input": {"id": "MUG-7"},
                }
            ],
        },
        {
            "role": "user",
            "content": [
                {
                    "type": "tool_result",
                    "tool_use_id": tool_use_id,
                    "content": "stock: 140, sales by week: 20, 35, 61, "
                    "suppliers: SUP-2, SUP-5",
                }
            ],
        },
    ],
)
```